**Q: My Claude skill is live, but it activates only some of the time. My guess is that the description needs work, more than the instructions. Sound right?**

That matches Anthropic's advice. Its guide to creating Skills says to monitor how a skill performs in real-world usage and iterate, and it pairs each symptom with a fix. If triggering is inconsistent, refine the description, the field in the SKILL.md file that determines when the skill activates. If outputs vary unexpectedly, clarify the instructions, which tell Claude how to execute the task. The guide compares this process to prompting, saying that "the best skills evolve through practical application."